**Could a leaked credential permanently wipe object versions under `slab/` in our EFS bucket with a delete call?**

Not while the `NobodyHardDeletesSlabVersions` statement stands. The bucket policy for an Enterprise Frontier Safeguards (EFS) customer-held S3 bucket on Claude Platform includes this denial:

```hcl
{
  Sid       = "NobodyHardDeletesSlabVersions"
  Effect    = "Deny"
  Principal = "*"
  Action    = "s3:DeleteObjectVersion"
  Resource  = ["${local.bucket_arn}/slab/*", "${local.bucket_arn}/safeguards-data/slab/*"]
}
```

It applies to every principal, so no request can permanently delete a version under either prefix. Two limits matter. The lifecycle rules still remove versions, and the statement has to be removed first if you ever want to empty the bucket. Anyone in the AWS account who can create IAM roles, or has wide S3 and KMS rights, can still delete files and cut off Anthropic's access.